The `←` key in a Claude Code session backgrounds that session and opens agent view, the research-preview screen that lists background sessions as rows. Version 2.1.210 changed two things about it. Claude's task list began moving with the conversation into the background session instead of being dropped. The row for the session you pressed `←` from also began keeping a bold, undimmed name after the selection moves to a different row.